# Code review: TypeScript upgrade to Claude API version 2026-10-21

**Pull request summary:** Raises `@anthropic-ai/sdk` to 1.0.0. Leaves `@anthropic-ai/bedrock-sdk` on its pre-v1 release. A worker in the repository calls a Claude model numbered 4.6 on Amazon Bedrock. A shell smoke test is unchanged and contains this line:

```bash
  -H "anthropic-version: 2023-06-01" \
```

**Comment 1, core SDK: correct target.** Version 1.0.0 of `@anthropic-ai/sdk` is the first TypeScript release that uses `2026-10-21`.

**Comment 2, mismatched packages.** A pre-v1 `@anthropic-ai/bedrock-sdk` needs a core SDK below version 1, so the package manager will install an older second copy of `@anthropic-ai/sdk` for it. The Bedrock package's v1 needs core v1, and the two should move in one upgrade. The same rule covers `@anthropic-ai/vertex-sdk`, `@anthropic-ai/foundry-sdk`, `@anthropic-ai/aws-sdk`, and `@anthropic-ai/google-cloud-sdk` if we add them.

**Comment 3, blocking: the worker's model.** Bedrock supports `2026-10-21` only for Claude 4.7 and later. While the worker calls a 4.6 model, it has to keep its current API version, which for SDK code means staying on the SDK version it has today. Please switch the worker to a Claude 4.7 or later model first, and then upgrade both packages together.

**Comment 4, smoke test.** The script calls the Claude API directly, so the SDK upgrade does not change its version. Set the `anthropic-version` header so that it exercises the new one:

```bash
curl https://api.anthropic.com/v1/messages \
  -H "x-api-key: $ANTHROPIC_API_KEY" \
  -H "anthropic-version: 2026-10-21" \
  -H "content-type: application/json" \
  -d '{
    "model": "claude-opus-5-6",
    "max_tokens": 1024,
    "messages": [{"role": "user", "content": "Hello, Claude"}]
  }'
```

**Status:** changes requested.